A developer whose own code resends a declined Claude request to a second model has one extra step for controlling spend: take the token that came with the refusal and send it along with the retry. Users of server-side or client-side fallback skip that step, because both handle it automatically. Sending the token redeems fallback credit, under which Claude Platform charges previously cached content at the cache read price.